The absence of a tool call request at an Inference hooks AI security server does not prove that Claude called no tools. Certain calls might be left out, and when a response has nothing but those, Anthropic sends no tool call frame (the request listing calls for a verdict). Extra frames can also appear: calls made by code that Claude is running are submitted separately, ahead of their execution. These come from the code execution tool. Only Claude Enterprise organizations can use Inference hooks.